**`TryPickToolUse` and the arguments it exposes (Anthropic C# SDK, beta)**

`TryPickToolUse` narrows a `BetaContentBlock` from a beta Claude API response to a `BetaToolUseBlock`, the block that carries a tool call. When the method succeeds, the block's `Input` property holds the call's arguments as an `IReadOnlyDictionary<string, JsonElement>` rather than a typed object. Each argument is looked up by its key and converted with the `JsonElement` extractor that matches its type: `GetInt32()` for an integer, `GetString()!` for a string.

```csharp
if (block.TryPickToolUse(out BetaToolUseBlock? tu))
{
    int a = tu.Input["a"].GetInt32();
    string s = tu.Input["name"].GetString()!;
}
```